**Q: I'm writing a parser for the Claude API's organization API key types. The creator info is just an actor type plus an ID, and the actor can be a user or a service account. Is that all of it?**

A: Yes. The `APIKeyCreatedBy` object identifies the actor that created the object using two fields. `type` is the type of that actor and is either `"service_account"` or `"user"`. `id` is a string holding the actor's ID.

```
APIKeyCreatedBy object
  type: "service_account" or "user"
  id: string
```

Your parser can read `type` to tell which kind of actor was the creator and `id` to tell which one.